A GitHub pull request can merge despite unmet approvals in a Claude Ship policy file if the check behind that policy hasn't been marked as required in GitHub. That check is Claude Approvals (public beta, Team and Enterprise plans), and making it required is the condition for it to block merges. Observe mode, where it reports the decision the policy would reach, is a further exception, since a merge normally isn't blocked in that mode.